# Questions and Answers: What Claude Does Inside Panther

**What kind of work does Panther give Claude?**
Panther, a security monitoring platform for the cloud, uses Claude in Amazon Bedrock predominantly for agentic tasks. According to Anthropic's case study, these focus on the interactive analysis, correlation and resolution of security alerts.

**Why does Panther consider Claude suited to it?**
Founder Jack Naglieri said Claude reasons especially well when it is presented with several data points that give context for why a behavior is happening and who is involved. For sophisticated analysis, the model he named was Claude 3.5 Sonnet.

**Which functions does Claude power?**
The case study lists five: interactive analysis and correlation of alerts, automated alert triage at junior/mid-level analyst capability, recommended refinements to security rules, detection-as-code feedback loops, and detection of novel patterns across enterprise data.

**How is customer data handled?**
The case study says that the single-tenant deployment on Amazon Bedrock, in which a customer's instance is separate from others, provides complete data isolation in each customer's AWS environment. It also provides secure proxy access to Claude without exposing sensitive data, granular control over data handling for compliance requirements, and direct integration with existing AWS security tools and services.

**What did Panther intend to do next?**
The company planned to extend Claude to more vertical security use cases, rule writing among them. Naglieri said Panther believes that a multi-agent security monitoring platform can lighten the mental load of running security operations while improving alert quality, triage time and the proactive identification of suspicious patterns.